**Could I clear out all the `workspace-` volumes in `cma` after reinstalling the Managed Agents sandbox chart? They look like leftovers.**

Don't delete them wholesale. Deleting a volume permanently deletes its files, and the reinstall of the self-hosted Claude Managed Agents sandbox chart keeps existing sandboxes along with their volumes. The true leftovers come from sandboxes that were deleted before you updated the owner references (step 6 of the move to the `v1beta1` Agent Sandbox API). Each of those left its volume behind.

Compare the two lists:

```bash
kubectl -n cma get pvc
kubectl -n cma get sandboxes
```

Volumes are named `workspace-<sandbox-name>`. Delete one only when the sandbox in its name is absent from the second list.